Between Claude Opus 5.6 and Claude Sonnet 5.6, the base price differs by a factor of two: Opus 5.6 is $4 / $20 per million input / output tokens, and Sonnet 5.6 is $2 / $10. Each has a context window of 1M tokens and a max output of 128K tokens. Each uses adaptive thinking, always on, in which the model decides how much to think. For both, the `effort` parameter defaults to `medium` on the Claude API, and the reliable knowledge cutoff is October 2026.